Everything checks out for the team running a trivia-night question generator on Claude Opus 5.5, yet one request came back with a 400 tied to preserved thinking, the Claude API check on replayed thinking blocks. The diagnosis carries no pattern. The comparison script `prefix_diff.py` finds no change between the two requests, and their digests match.

Most preserved-thinking failures trace to something the app altered, such as trimmed tool output or a rebuilt prompt. This combination does not. A dropped block or a 400 on a pair where nothing sent differs is not a bug in the harness, the app code that assembles requests.

Rewriting the storage layer would not address it. Note the request id of the failing call and report it to Anthropic.